A computational biologist named Raúl notices that his AI-assisted analysis stops whenever he leaves his desk. He asks Claude for one step, reads the reply, asks for the next, and nothing advances during his teaching hours.

The Claude Academy course AI Fluency for Scientists (beta) names the limit he has hit. In a chat, the user directs every step, so the AI saves time only while the user is there. The course section "Learn to work agentically" shows how to hand over a whole workflow and how to know whether the result can be trusted. Raúl would finish that section with two things: a tested skill that does part of his work the way he would, and an agent that reports on his field every week.